Changes made while running a newer release of self-hosted Claude Managed Agents aren't necessarily reflected in the files of the release you roll back to. For a deployment with workload authorization grants (beta), the signed JWTs traded for agents' OAuth access tokens, edit those files first and start the old release second. Take out again any access that you had removed, and redo the key change so that an earlier signing key doesn't return.